Six skills and a connector to `mcp.makebox.ai` make up the Claude marketplace plugin for setting up Etsy options. Planning is handled by `plan-options`, adding choices by `add-variations` and `add-personalization`, price and stock changes by `change-option-prices`, photo links by `option-photos`, and review for mistakes by `check-options`. Makebox is the connector that reaches `mcp.makebox.ai`. The plugin that bundles all of these is called Variations & Personalization for Etsy.